**I assumed the `settings` in my Claude Tag channel list were the final, effective values. A colleague says they aren't. Who's right?**

Your colleague, unless you asked for inherited values. On `GET /v1/organizations/claude_tag/slack_channels`, the List Slack Channels endpoint of the Claude API's beta Claude Tag organization API, an optional boolean named `include_inherited` decides what `settings` means. When you omit it or set it to `false`, `settings` contains only what each channel itself stores, without regard to the settings levels above the channel. That view shows what was stored on the channel directly. For the values that apply once higher levels are considered, send `include_inherited=true`.